A new IT administrator at a publishing house has inherited the company's Claude setup. Nobody left notes, and he wants an overview of the credentials in the organization before he touches anything.

The call he needs is List API Keys, part of the Claude API's beta organization API. It is a GET request to the base path of the API keys resource:

```
GET /v1/organizations/api_keys
```

This path carries no key ID. That sets it apart from the other five endpoints in the resource (Retrieve, Update, Enable, Disable and Revoke API Key), each of which includes `{api_key_id}` and acts on a single key. For a broad look at the organization's keys, the administrator starts with List API Keys; when he wants information about one particular key, he switches to `GET /v1/organizations/api_keys/{api_key_id}`.